The US inference geography, selected with `inference_geo="us"`, is the Claude Platform on AWS option that confines model inference to US data centers. It is billed with a 1.1x pricing multiplier, whereas the Global geography uses standard pricing. The `inference_geo` parameter is accepted by Claude 4.6 and later models. Binding a workspace to a US AWS region is not a substitute for it: the region controls the gateway endpoint and the scope of AWS-side resources, and it leaves the location of inference unpinned.